"Bundle" is the Claude Tag term for a named set of access that Claude can use in Slack. The set can hold things such as connectors, repositories, plugins, credentials and domains, and it can carry instructions for Claude, although instructions are optional. Attaching the Bundle to a Slack channel or workspace lets Claude work with a team's tools there. Bundles can be attached through the Claude Tag API, which is in beta and available to Claude Enterprise organizations only.